**Claude Discord**

The Claude Discord is an online space for people who build with Claude. According to Anthropic, it offers three things: real-time help, project sharing, and active discussions with thousands of developers. The Claude Community page lists it among the places to connect with other builders online in order to learn and share.